`mcpdod.lock` is the single-instance lock of `mcpdod`, the daemon that the MCP Inspector's `mcpdo` command (Inspector v2) starts in the background to keep connections open. The file holds the daemon's pid (process ID), has mode `0600`, and sits in the daemon directory, which defaults to `~/.mcp-inspector`. A clean stop removes it. A lock left by a dead daemon is reclaimed by the next one, and a live daemon is never taken over.